**Progressive prompting and its cost in Claude Sonnet 5 coding agents**

Progressive prompting here means conveying an ambiguous or underspecified coding request gradually, over multiple user turns. With Claude Sonnet 5, this pattern tends to be relatively less token-efficient than a well-specified description given upfront. Performance sometimes suffers as well. The effect is a tendency, and the loss in performance is not present in every case.